**Sign Out User is not a lockout**

Sign Out User (`POST /v1/organizations/users/{user_id}/sign_out`), a Claude API endpoint in beta for Claude Enterprise organizations, does not keep a member out of Claude. The member keeps their role and can sign in again right away. There are two ways to keep the person out: remove them from the organization, or, if the organization uses single sign-on, block them in the identity provider.